After the previous marketer left, Tomás inherited his cycling club's Mailchimp account. It holds years of lists, old campaigns and automated emails, and he has no idea which problems to tackle first.

One of the 12 skills in Mailchimp Skills – Automations.app, a plugin in the Claude marketplace, is built for this review. The listing describes `mailchimp-account-audit` as auditing a Mailchimp account from sanitized reports or user-provided settings, then prioritizing fixes in four areas: audience, campaign, deliverability and automation.

The inputs matter for how Tomás prepares. The audit is based on material he supplies, so he gathers reports from the account in sanitized form, or writes out the account's settings, and gives them to Claude. Because the skill prioritizes the fixes, the result addresses his actual question of what should come first.